**A 400 error when inviting with no free seats**

On a plan whose members come out of a finite pool of purchased seats, inviting someone while every seat is taken produces an HTTP 400 error instead of buying another seat. When seats are available, the invitation takes one from the lowest tier that still has room, without the caller asking for it. No request field selects a seat tier. This is the seat behavior of the Create Invite operation in the Claude API, `POST /v1/organizations/invites`.